**A coworker gets a small password form when Claude hits a login in a task, but I never see it. We both use Claude Desktop on 3P. Is my install broken?**

Not necessarily. That secure sign-in form, where you type a password or one-time code and the app enters it on the site, has several limits in Claude Desktop on third-party (3P). It requires version 20.3155.0 or later, running on macOS or Windows. Some sites never get the form. And if your configuration sets `projectCoordinatorEnabled` to `true`, tasks that belong to a project don't show it either. In any of these cases you can still log in: open the site in the **Browser** pane and sign in there directly.